**Q: We're happy on Claude Opus 4.8, but our agent tasks keep getting harder. Would Claude Opus 5 blow up our budget or force a rewrite?**

Neither is likely. Claude Opus 5, built for complex agentic coding and enterprise work, is a drop-in upgrade at Claude Opus 4.8's pricing of $5 input and $25 output per million tokens. That is half the cost of Claude Fable 5.1, though the Fable models remain the highest-capability tier.

Its 1M context window is both default and maximum, and output tops out at 128K tokens. The prompt-cache minimum falls to 512 tokens from 1024 on Claude Opus 4.8. Fast mode exists on the Claude API only. Claude Opus 5 also has its own rate-limit bucket, separate from the combined Opus 4.x pool.